**Interview question with a model answer: explaining Resumable Messages**

*Question.* A user's long Claude response stops partway through a paragraph. How do Resumable Messages help, and what does the client have to keep?

*Model answer.* Resumable Messages are a beta feature of the Claude API for obtaining the rest of a cut-off response instead of a second attempt at it. An assistant turn is allowed to span more than one request. The paused response carries a resumption token, and when the client returns it, Claude picks up the work where it left off.

The client keeps two things: the token and the blocks that were completed. It does not return the partial paragraph, which appears in `incomplete_content`. The token stands in for that incomplete block, and the API replays the block itself on resume. The text block that comes back is whole, combining what was written before the pause with what was written after it.

The finished turn is the collection of complete blocks from each response. If the first response finished a thinking block and the second delivered the text block, those two blocks together form one assistant turn.

*Follow-up.* Can the client count on receiving a token?

*Model answer.* No. The API can pause and issue a token when a response stops at `max_tokens`, at the server timeout, or with `pause_turn`. Because the feature is meant for long responses, a short one might not get a token, and client code has to handle that case.

*What to listen for.* Strong candidates do not propose pasting partial text onto the continuation, since the block already arrives whole.